**Q: We're moving Claude traffic to Microsoft Foundry and Google Cloud. Do we keep fallback credit, and does the token behave the same everywhere?**

You keep it on both. Fallback credit, which returns a token on a refusal so that a retry on another model costs less, is in beta on these platforms:

- Claude API
- Amazon Bedrock, including bedrock-runtime
- Claude Platform on AWS
- Claude Models on Google Cloud, Anthropic managed and Google managed
- Microsoft Foundry

One difference concerns what the token is bound to. Amazon Bedrock and the Google managed version of Claude Models on Google Cloud have no workspaces, so there the token is bound to your caller identity. Send the `fallback-credit-2026-07-01` beta on the first request and on the retry.